**I removed someone from our Claude organization, but they still show up on the Members page. What now?**

Work through three steps at claude.ai under **Organization settings > Members**:

1. Open the person's row menu and select **Sign out everywhere**. This ends their sign-ins to the organization, including Claude Code sign-ins on remote machines from Claude Desktop SSH sessions.
2. If your identity provider manages membership through SCIM, have an Owner select **Check for updates** under **Directory sync** on the **Members** page, then **Sync** in the dialog.
3. Check the **Members** page again, waiting for any sync to finish first.

Should the member still be listed after that, contact Anthropic support.